# Code Review: Building `tool_result` Blocks for Claude Async Tools

A Python tool loop for the Claude API, on a model that supports async tools, submitted two helpers. The first starts a slow custom tool call whose output will follow later. The second reports a failure.

```python
def started(call_id):
    return {"type": "tool_result", "tool_use_id": call_id,
            "content": "The tests are still running."}

def crashed(call_id):
    return {"type": "tool_result", "tool_use_id": call_id,
            "content": "", "status": "failed", "is_error": True}
```

**`started` closes the call.** The sentence in `content` claims that work continues, but the block has no `status`. A first result without `status` is final regardless of its text, so no later result is accepted. An async call needs `"status": "running"` on its first result.

**`crashed` sets two fields that can't coexist.** A block may not contain both `status` and `is_error`, no matter which values they hold. One is enough here, because `failed` means the same as `is_error: true`.

**`crashed` also sends empty content.** A `failed` result follows the rule for `is_error: true`: its `content` has to be text, and that text can't be empty.

The revised helpers:

```python
def started(call_id):
    return {"type": "tool_result", "tool_use_id": call_id,
            "content": "Started job 12. The tests are still running.",
            "status": "running"}

def crashed(call_id):
    return {"type": "tool_result", "tool_use_id": call_id,
            "content": "The test runner crashed.", "status": "failed"}
```

A success helper could use the third value, `completed`, which says that the call has ended. Omitting both `status` and `is_error` expresses the same thing. Of the three values, only `running` leaves the call open for more results.